**Q: I broke a skill's quarterly spend down per user, and the users add up to less than the ungrouped figure. Am I missing pages?**

Possibly not. On the Claude API's Get Skill Usage endpoint (Claude Enterprise plan, `read:analytics` scope), `estimated_overage_spend` and `attributed_list_price` are addable across days, so date-range rollup mode returns the window's sum. With `group_by[]=user_id`, each row's `estimated_overage_spend` is that user's own attributed spend:

```
GET /v1/organizations/analytics/skills?starting_date=2026-07-01&ending_date=2026-10-01&group_by[]=user_id
```

On `group_by[]` and `filter[]` requests, however, both amounts can total below the ungrouped value for the same skill and dates. Spend attributed to a member–skill pair with no counted usage on that day is excluded from those cuts. Once you have followed `next_page` to the end, a remaining gap is expected.